The Workday Developer Agent plugin for Claude Code requires a Workday Developer Platform account. Setup has three steps:

1. Download and install the Workday Developer CLI (`wdcli`) from the Workday Developer Portal and sign in.
2. Install the Workday Developer Agent extension in VS Code or Cursor and sign in.
3. Install the plugin in Claude Code.

The plugin lets Claude Code delegate Workday Extend app tasks to Workday Developer Agent.